A pet-supply subscription company's rollout script assumes partial success: send six new extensions for Claude in Slack, then retry whichever ones failed. After one error, none of the six is present.

Update Bundle Plugins in the Claude Tag API (beta, Claude Enterprise only) has no partial result. It checks each added plugin, meaning one that the Bundle (the configuration attached to Slack channels or workspaces) doesn't already hold. Should even one miss a condition for adding plugins, such as ownership or content scanning, the response is `400` with `plugin_not_available`, and nothing from the request is stored.

Plugins already in the Bundle aren't checked, so look for the cause among the six additions. Fix or drop the ineligible one, then resend the full `plugin_ids` list. An organization with restricted changes might be unable to add any plugin, however the list is trimmed.